**Word versions that can't run Claude for Word**

*Does the Claude add-in work on iPad? And on my Word 2019?*

Neither. Claude for Word does not run on Word on iPad, Word on Android, or Word 2016 and 2019 under a perpetual or volume license. It also does not run on Microsoft 365 Word builds older than Version 2205 on Windows or version 16.61 on Mac.

What does work: Word on the web; Word on Windows with a Microsoft 365 subscription at Version 2205, build 15202.10000 or later; and Word on Mac at version 16.61, build 22040100 or later, on macOS 13.3 or later. On an earlier macOS, use Word on the web in a current browser.